**Briefing: The Reported Results of Inscribe's Use of Claude**

*Subject.* Inscribe, a small North American company in financial services, builds AI Risk Agents on the Claude Platform. These agents take over fraud detection, document verification and risk analysis work for banks and fintechs. Anthropic's customer case study reports three headline results, and each has its own scope.

*Review time: 20x.* According to the case study, Inscribe used Claude to bring fraud review time down from 30 minutes to 90 seconds. Thirty minutes is 1,800 seconds, and 1,800 divided by 90 gives the reported 20x reduction.

*Output: 70x.* This figure comes from one client example and is not presented as a result for all of Inscribe's customers. A representative of a leading fintech client said: "We've increased our loan application processing capacity by 70 times without adding headcount with Inscribe's AI Risk Agents." The representative called the change transformative for the client's business growth and customer satisfaction.

*Implementation: one day.* The case study lists implementing new AI models in one day as the third result. Inscribe already ran on Amazon Web Services (AWS) infrastructure, and Claude integrated with it. Conor Burke, CTO and co-founder of Inscribe, said: "We started testing and deploying Claude in Amazon Bedrock within a day," adding that this allowed the company "to iterate and refine our AI Risk Agents quickly."

*Attribution.* The 20x figure is the case study's claim, the 70x figure is confirmed in the words of a single client's representative, and the account of deployment in Amazon Bedrock comes from Burke.